**Proposed threads and a few at a time: starting limits for a new project**

Two starting limits are recommended for a new Claude Code project: ask Claude to propose threads before it starts them, and ask it to run only a few at a time. Threads are the parallel sessions that do each task. The limits are temporary, so drop them once a few threads have come back the way you want. Projects are in public beta on Pro, Max, Ultra, Team, and Enterprise plans.